After an e-commerce company buys a small startup, an engineer adds the startup's GitHub repositories to a Bundle so Claude can help with the code. The update returns `400`:

```text
an entry names nothing that Claude's GitHub App reaches in a GitHub organization connected in claude.ai; `details.repositories` lists each one
```

The Claude Tag API (beta, Claude Enterprise organizations only) calls this `repository_not_available`. An added entry, meaning one that isn't in the same list in a current read, names nothing that Claude's GitHub App reaches in a connected GitHub organization.

There is no need to test the repositories one at a time, since `error.details.repositories` lists every offending entry. For each one, the engineer checks two things: the connection in claude.ai, to see whether the startup's GitHub organization is connected, and the App's installation, to see whether it reaches that repository.